Subagent control on Claude Opus 5 takes two forms in a harness that supports subagents, which are helper agents given part of a task. The first is explicit prompt guidance on which scenarios warrant delegation. The second is deterministic caps on how many agents can be launched. Control matters because Claude Opus 5 delegates more readily than prior models. Delegation pays off for independent, sizeable tracks of work, but on small tasks it multiplies cost and time.